Reading a tab's logs twice in a row does not return the same entries twice in the Claude API's browser use tool (`browser_toolset_20260801`). The second read includes only what built up after the first, tracked per tab. Output is text with one entry per line. For console output that means a log, warning, or error, returned by `read_console`; for traffic it means a request's method, URL, status, MIME type, and timing, returned by `read_network`. The two members are optional and must be enabled in `configs`.